# A conversation about what the thread helper recovers from

Two engineers were pairing on a TypeScript trip-planning assistant that uses message threads, the Messages API beta that keeps a conversation on the server for a short time. This code was on screen:

```typescript
import Anthropic from "@anthropic-ai/sdk";

const client = new Anthropic();

const thread = client.beta.messages.thread({
  model: "claude-opus-5-6",
  max_tokens: 16000,
  cache_control: { type: "ephemeral" },
  system: "You plan weekend trips.",
  unsupportedRequestBehavior: "continue_unthreaded",
});

const reply = await thread.send({ role: "user", content: "Ideas for two days by the coast?" });
```

**Ines:** You forgot `await` on the constructor.

**Marek:** It isn't awaited. Only `send` is.

**Ines:** Suppose the user wanders off and the thread expires.

**Marek:** The helper gets `thread_not_found` and replays the full conversation, one time. `thread_already_continued` and `thread_continue_in_flight` trigger the same single replay.

**Ines:** Where does it get the conversation from?

**Marek:** It keeps every turn itself. That's part of why it's preferred to hand-written `thread` fields. It also sets the beta header, creates the thread on turn one, and keeps `system` and `tools` off the continue requests.

**Ines:** Then we can delete our messages table.

**Marek:** No, its copy lives in memory and nowhere else. A deploy restarts the process and that copy is gone. Users come back to their plans, so we store the messages ourselves.

**Ines:** And `continue_unthreaded`?

**Marek:** That covers a different case, where the API refuses threads altogether, for example for an organization that has HIPAA readiness enabled. The helper then sends the request with no `thread` field.